**`disallowed-tools` in a Claude Code skill**

`disallowed-tools` is a skill frontmatter field that blocks the listed tools while the skill is active. Its reach depends on whether the skill sets `context: fork`, which runs the skill as a forked subagent. Without `context: fork`, the restriction covers calls Claude makes after you or Claude invoke the skill, for the rest of that turn. With `context: fork`, it covers the forked subagent's calls. Blocking tools across all skills and prompts takes deny rules in permission settings.